**Comparison: two ways to read results in Email Marketing for GoHighLevel**

MakeBox's Email Marketing for GoHighLevel plugin, found in the Claude marketplace on claude.com, covers both ends of an email campaign. At the front, it lets a person compose a newsletter or campaign email, view it as it looks in the inbox, keep it as a GoHighLevel draft and schedule it after giving a yes. At the back, it shows how many people opened, clicked, unsubscribed or were not reached. Two of its skills, the named tasks that the plugin includes, deal with that second part.

| | `check-email-results` | `compare-email-campaigns` |
|---|---|---|
| Scope | An email campaign | Two or more email campaigns |
| Measures named | Opens, clicks, unsubscribes, spam reports, bounces | Opens, clicks, unsubscribes, bounces |
| What it adds | A plain-words reading and what to do next | A statement on whether the difference means something |
| Typical question | How did our newsletter do? | Which newsletter worked better? |

Four measures appear in both descriptions: opens, clicks, unsubscribes and bounces. Spam reports are named only in the description of `check-email-results`.

The skills also end differently. A results check closes with advice on the next step for the campaign. A comparison closes with a judgment on the gap between campaigns: its description says that it will "say honestly whether the difference means something."